**Beginner question: is there a switch that makes a tool call mandatory, or can Claude always choose to skip my tools?**

There is one, called forced tool use: Claude calls a tool even when it could answer directly. In the Claude API you set it through the type of the `tool_choice` parameter:

- `tool`: you name the tool, as in `{"type": "tool", "name": "get_weather"}`.
- `any`: Claude picks which tool, as in `{"type": "any"}`.

Two limits apply. Claude Fable 5.2 and 5.1, Claude Mythos 5.2 and 5.1, Claude Opus 5.6 and 5.5, and Claude Sonnet 5.6 and 5.5 return a 400 error for both types. Other models, such as Claude Opus 5, accept it, but return an error if you combine it with manual extended thinking (`thinking: {type: "enabled"}`).